The design-playground template of the Playground plugin's playground skill (anthropics/claude-plugins-official) tells Claude how to word the prompt that a playground generates for copying. It should read as a direction to a developer, not a spec sheet. The template's sample combines the intended feel, concrete values and hover behavior: "Update the card to feel soft and elevated: 12px border-radius, 24px horizontal padding, a medium box-shadow (0 4px 12px rgba(0,0,0,0.1)). On hover, lift it with translateY(-1px) and deepen the shadow slightly."